**Questions to Ask Before Adding Clerq MCP to a Patent Research Workflow**

A team that does patent research with large language models (LLMs) can weigh the Clerq MCP plugin from the Claude marketplace by working through four questions.

**What would the LLM gain?** Connecting opens up Clerq's proprietary semantic patent search engine and its retrieval capabilities to the LLM. The Clerq MCP listing predicts a dramatic improvement in patent research workflows as a result. A team should treat that prediction as a claim made by the listing, separate from the description of what the connection provides.

**How does the team start its searches?** Some researchers begin with a description in everyday wording, and others begin with a patent they already know by number. Either starting point fits, because the Clerq MCP supports natural language queries and patent number queries alike.

**Which tools come with it?** There are five. Two share a subject in their names, `start_patentability_triage` and `get_patentability_triage`. The other three are `natural_language_patent_search`, `find_similar_patents` and `get_patents`. A team can compare this set with the steps in its own research process.

**How much ground does the corpus cover?** According to the listing, Clerq's patent corpus extends over more than 60 patent jurisdictions and includes more than 169M patents.